A mobile developer notices a typo in a string Claude just wrote and also wants to run the test suite before committing. In the past that meant switching to a separate editor and a separate terminal window. The redesigned Claude Code desktop app, released April 14, 2026, brings both tools inside.

Its integrated terminal runs tests or builds alongside the session, so he can start the test suite next to the conversation with Claude. Its in-app file editor opens files, accepts spot edits made directly, and saves the changes, which covers the typo. Anthropic added these commonly used tools so that users can review, tweak and ship Claude's work without bouncing over to their editor.